**Reporting historical results in the initiating-coverage skill**

Anthropic's financial-services repository on GitHub includes an equity-research vertical plugin, and that plugin contains the initiating-coverage skill. Task 5 of the skill, Report Assembly, produces the final Word (DOCX) report and may start only once Tasks 1 through 4 are complete. Its Phase C builds Section 3, Financial Analysis, on pages 18-30. The phase calls for new writing that interprets quantitative data: Claude is told to read the Excel financial model from Task 2 with the XLSX skill and to turn that data into Word tables with the DOCX skill.

Historical Performance comes first, at 1,200-1,800 words. Claude opens `[Company]_Financial_Model_[Date].xlsx`, reads the `Income Statement` and `Revenue Model` tabs, and calculates key metrics such as revenue CAGR (compound annual growth rate). The analysis should lead with numbers, following the pattern "Revenue grew from $XXM in 2020 to $XXM in 2024, representing a XX% CAGR. This growth was driven by..."

A full income statement follows. The whole tab, 40-50 rows, goes into a Word table with every year column, shown in the workflow as historical 2020A-2024A and projected 2025E-2029E. All line items are included, among them Revenue, COGS (cost of goods sold), Gross Profit, Operating Expenses, EBITDA (earnings before interest, taxes, depreciation and amortization) and Net Income.

Revenue is then broken down in two ways, each with a mandatory chart and a table drawn from the Revenue Model tab. The product chart accompanies a 20-30 row table giving product name, historical years, projected years, % of Total and YoY (year-over-year) Growth. The geography chart accompanies a 15-20 row table of regions with historical and projected years.